Broken thumbnails keep appearing in a greeting-card company's idea gallery, which links to files and artifacts from designers' Claude chats. The developer checks his own logs, sees that his code never deleted anything, and suspects an outage.

When Claude's Compliance API returns a 404 that names a resource for an ID that used to work, the content is usually gone, and his code need not be the cause. It can disappear in three ways. A Compliance API delete call can remove it, and those deletes are permanent. A retention policy can remove it. For a file or artifact, a user may have deleted its chat in claude.ai.

The gallery should remove such IDs from its queue. One exception applies to files in the new projects experience: an ID from before the file's last save usually returns 404 while the file remains.